Keeping track of where candidates stand, from the point they are sourced to the point an offer is accepted, is the job given to one skill in Anthropic's HR plugin. That plugin lives in the anthropics/knowledge-work-plugins repository on GitHub, is designed primarily for Cowork, Anthropic's agentic desktop application, and also works in Claude Code. The skill's opening instruction reads "Help manage the recruiting pipeline from sourcing through offer acceptance," and its name is `recruiting-pipeline`.